**Q: New hire here! I'm joining a team that uses Claude through Amazon Bedrock, and API references are a bit dry for day one. Is there an AWS article about a Claude model on Bedrock that I could read too?**

Yes. The AWS blog has a post titled "Introducing Claude Sonnet 4.5 in Amazon Bedrock," and you can read it at this address:

https://aws.amazon.com/blogs/aws/introducing-claude-sonnet-4-5-in-amazon-bedrock-anthropics-most-intelligent-model-best-for-coding-and-complex-agents/

As the title indicates, its subject is one model version, Claude Sonnet 4.5. It is an additional resource for developers who use Claude on Amazon Bedrock's `bedrock-runtime` endpoint, where requests go through the `InvokeModel` and `Converse` APIs. If your onboarding also touches on cost, AWS's Amazon Bedrock pricing page is at https://aws.amazon.com/bedrock/pricing/.